An orchestra's IT developer collects plugins that staff built for themselves, for an internal showcase, and wants to send each owner a note saying their plugin was fetched. She plans to trigger the notes from activity events and read the owner's name from each one.

In a Claude Enterprise organization, downloading a member-owned plugin's archive through the Plugins API can produce a `claude_plugin_archive_accessed` event on the Compliance API Activity Feed. The event carries no names. It identifies the API key (as `api_actor`), the plugin and its marketplace, the version, and the owning member, all by ID, so the display name must come from elsewhere.

Two more behaviors affect her design. Each repeated download can add another event, so she should remove duplicates by plugin and version before sending. The feed may also record nothing for a download, so some notes would never be triggered.